Only 23% of C-suite leaders said that their AI initiatives had achieved sustained, enterprise-wide impact. Anthropic used that number in September 2026, in "Deploying AI from pilot to production," to back its claim that an AI pilot can succeed without guaranteeing success once the rest of the organization is involved. The figure reflects what the leaders themselves reported, and it comes from Accenture's July 2026 Pulse of Change report.